**Decision Guide: What Happens to Your Practice Profile When Setup Runs**

The `cold-start-interview` skill in the litigation-legal plugin (repository anthropics/claude-for-legal) decides what to do by reading the practice profile, the CLAUDE.md file kept at this config path:

```
~/.claude/plugins/config/claude-for-legal/litigation-legal/CLAUDE.md
```

- **The file does not exist.** The interview starts.
- **It contains `<!-- SETUP PAUSED AT: -->`.** Claude offers to resume from the marked section.
- **It has `[PLACEHOLDER]` markers and no pause comment.** The template was never completed, so Claude offers a choice between starting fresh and resuming where the placeholders begin.
- **It is populated, with no placeholders and no pause comment.** The plugin counts as configured, and the file is not overwritten without `--redo` or asking you first.

An older profile may sit at the previous cache location:

```
~/.claude/plugins/cache/claude-for-legal/litigation-legal/*/CLAUDE.md
```

If that copy is populated, meaning it has no `[PLACEHOLDER]` markers, and nothing exists at the config path, Claude is told to copy it to the config path and show you what was migrated.

Two flags change the behavior. Choose `--redo` to run the full interview again and overwrite the profile. Choose `--check-integrations` to re-scan MCP connectors and refresh only the `## Available integrations` table, for example after setting up Gmail, scheduled-tasks, document storage, a DMS or a CLM.

When a profile is written, it goes to the config path, and parent directories are created as needed. The template at `${CLAUDE_PLUGIN_ROOT}/CLAUDE.md` supplies the section scaffold, and the footer is dated. Before finalizing, Claude is to ask: "Here's what I captured — anything wrong?"